An overnight subtitle-translation job treats every 429 from Claude as "slow down" and loops until it succeeds. One morning it is still looping. On the Claude API, a 429 `rate_limit_error` comes both from hitting a rate limit and from reaching the monthly spend cap, and a spend-cap 429 keeps failing until access resumes.

On the Messages API, the spend-cap response identifies itself inside the `error` object:

```json
"details": { "error_code": "enforced_spend_limit_reached" }
```

The job can check for that code and stop. Other APIs that return this 429, such as Claude Managed Agents, don't add the code. There, only the `message` separates the two causes, and code shouldn't match on it. The job should therefore limit its retries after a 429 instead of looping without end.